**Q: Canopy has four default statuses, so I take it there are four status categories too, with In Review as its own?**

There are only three categories, and In Review is not one of them. The Canopy build plan in Anthropic's archived `riv2025-long-horizon-coding-agent-demo` repository defines the status categories as To Do (work has not started), In Progress (work is actively being done) and Done (work is complete).

The four default statuses map onto those three. To Do belongs to the To Do category and Done to the Done category. In Progress and In Review both fall under the In Progress category.